An agent that tidies spreadsheets for a catering company sometimes needs a person to approve an action. The developer's stopgap is a small terminal script that prints session activity and reads "y" or "n" from the keyboard, and it has become one more thing to maintain.

The Anthropic CLI, `ant`, includes an interactive session viewer that covers this job:

```
ant beta:sessions connect
```

The command, which sits under the CLI's `beta:sessions` group, shows a session interactively in the terminal. It has keybindings for operating the viewer from the keyboard. It also has a prompt for tool calls, where the user chooses to allow or deny the call. That prompt is what the yes-or-no script was imitating, so the developer can watch the catering agent's session and answer its tool calls from one place without custom code.